**Why SEP-1577's `toolChoice` cannot turn off parallel tool calls**

Limiting a model to one tool call at a time is not something the `toolChoice` param of `sampling/createMessage` offers in the accepted design of Model Context Protocol (MCP) proposal SEP-1577 (created 2025-09-30, Final, kept as a historical record). The OpenAI and Anthropic APIs had a way to do it, but the Gemini API did not. Promising the option would have meant surprise multiple tool calls, or unexpected failures and expensive retrying. The boolean meant for this, `disable_parallel_tool_use`, was therefore dropped from `ToolChoice` on Nov 10, with the plan to bring it back once Gemini had any way of supporting it.